**Q: Our templates use a couple of H1s per page, and we repeat the main keyword as often as we can. I figure `/seo-audit` in the Marketing plugin is fine with that?**

It isn't, on either count. The on-page checklist of the `/seo-audit` skill in the Marketing plugin (anthropics/knowledge-work-plugins) calls for exactly one H1 tag per page, and that H1 should include the primary keyword, a high-intent term tied directly to your product or service. H2 and H3 headings should form a logical hierarchy, using secondary keywords (supporting terms and variations) where natural.

On repetition, the checklist wants the primary keyword to appear in the first 100 words and be used naturally throughout, not over-stuffed.